**A conversation about closing out an eval loop**

Priya and Tomas had spent several rounds hill-climbing a Claude-powered support app, changing it and rerunning a fixed eval with `/claude-api hillclimb`. The budget was spent, and they were deciding what to ship.

"The last round has our best train score," Tomas said. "Leave the repo there?"

Priya pointed out that train cases were the ones they had read while iterating, and that an earlier round had scored higher on test. The codebase belongs at the version that won on test, she said, and the number to lead with is the test-score difference between baseline and that winner.

Tomas asked whether that meant another eval run. Not with their train/test split, she answered, since the per-round runs had already produced both test scores. The optional three-way split would be different: it holds back a test slice, which is run once the loop ends, against the baseline and the winner and no other version.

"And if we had skipped splitting?"

"Then we would give the whole-set delta and mark it **directional**."

They turned to `narrative.md`, the running record of the loop. Tomas had moved the status table to the bottom to make room for prose. Priya moved it back, because the final version keeps the table on top with a four-part executive summary beneath it. She listed the parts: **Recommended change**, **Versus baseline**, **Why trust this** and **What else was tried**. The last round's edit, which raised train but lost on test, would go under the fourth heading, and the train improvement would be presented as supporting detail.